**My MCP server runs locally over stdio, and Claude Desktop keeps failing `ui.domain` validation for its MCP App. What URL am I supposed to hash if it's just on my machine?**

There isn't one. The `_meta.ui.domain` value that Claude expects is built from a SHA-256 hash of the connector URL, and a local stdio connector has no URL, so `ui.domain` isn't available for it.

You have two options. Remove the `ui.domain` field from the resource and keep the server local, or deploy the server as a remote connector and hash that connector's exact URL. The remote option is the one to take if your app runs its own OAuth flow, since that needs the shared sandbox origin that `ui.domain` provides.